**One mechanism for a window full of both talk and tool output**

A long agent run on the Claude API fills its context with user messages, replies and tool results, until it either hits the limit or drowns in tokens. A developer who wants a single mechanism that handles conversation and tool output at once, and lets the work go on, is looking for compaction, which replaces older history with a summary. The choice has limits: exact details are not reproduced word for word, and the summary does nothing to preserve progress between separate sessions.